`content_block_delta` events deliver the incremental content of a Claude API stream, and `event.delta.type` tells them apart. A `thinking_delta` holds its content in `event.delta.thinking`, while a `text_delta` holds its content in `event.delta.text`. With the TypeScript SDK, a `switch` on the delta type selects the right field.

```typescript
// stream comes from client.messages.stream(...)
for await (const event of stream) {
  if (event.type === "content_block_delta") {
    switch (event.delta.type) {
      case "thinking_delta":
        process.stdout.write(event.delta.thinking);
        break;
      case "text_delta":
        process.stdout.write(event.delta.text);
        break;
    }
  }
}
```